An editor at a cooking magazine wants to know what permission rule applies when her recipe-research agent runs a web search. The freelancer who maintains it uses the Anthropic Terraform provider, a public beta release for managing Claude Managed Agents resources as code. Its `anthropic_beta_agents` data source exposes the permission policy for tool execution at this path:

```
items.tools.agent_toolset_20260401.configs.web_search.permission_policy
```

Three read-only nested variants appear inside it: `always_allow`, `always_ask` and `auto`. The freelancer opens each one expecting further options and finds nothing, because none of the three has attributes of its own. The variant names are all that the block offers. The `permission_policy` blocks for the `web_fetch` and `write` tools in the same data source list those same three variants.